### How can I tell "waiting on me" from "finished"?

*New to Claude Managed Agents and using the TypeScript SDK. Is `session.status_idle` my signal to stop reading the stream, or can more work follow it?*

More can follow, so inspect the stop reason on the event. When `event.stop_reason.type` equals `"requires_action"`, the session is waiting on your client, and the turn is still open: keep reading. Any other stop reason means the loop may exit.

```typescript
const stream = await client.beta.sessions.events.stream(session.id);

loop: for await (const event of stream) {
  switch (event.type) {
    case "session.status_idle":
      if (event.stop_reason.type !== "requires_action") break loop;
      break;
  }
}
```

In a complete client, the same `switch` also handles the tool call events that need your confirmation or result, and the stream is opened before you send the `user.message`.